The capacity plan for an election-night results explainer multiplies the newsroom's Claude API rate limit by the hours of coverage and labels the product "reserved throughput." An editor asks whether that amount can be counted on.

It cannot be treated as reserved. Claude API limits, both rate limits on requests and spend limits on monthly cost, represent maximum allowed usage and are not guaranteed minimums. They exist to prevent API abuse, to reduce unintentional overspend and to distribute resources fairly among users, and they are designed to minimize impact on common customer usage patterns.

The newsroom should relabel the figure as a ceiling and plan the night below it, with a fallback such as prewritten explainers for moments when a request fails. If the ceiling itself is too low for the expected traffic, the organization can request higher limits.